`geo` is an optional body parameter of the Claude API's beta Update External Key endpoint, and it sets the data residency geo of an organization's CMEK external key config. Its type is `"us"` or null, since `us` is the only supported geo. The field cannot be changed once any workspace references the config.

```json
{"geo": "us"}
```